**Interrupting or archiving the work of a single agent**

A lead agent has handed tasks to three subagents, and you want to stop one of them, read what another has done, and deal with tool permissions for all three. Multiagent orchestration in Claude Managed Agents, which is in beta, allows this because every agent's events are kept in a separate stream. The unit that you list, read, interrupt or archive is the agent's session thread.